**Status updates written for a specific audience**

Executives, engineering teams, and customers are the audiences for which Anthropic's Product Management plugin tailors status updates. To get a weekly, monthly, or launch update that draws its context from connected tools, a user runs `/stakeholder-update`. Templates for each audience, the communication of risks, and the documentation of decisions are the three subjects gathered in the plugin's skill named `stakeholder-comms`.